The Zillow plugin for Claude includes four tools named for Zestimates, which are Zillow's estimates. They are `get_zestimate`, `get_rent_zestimate`, `get_zestimate_history` and `get_zestimate_info`. All four names start with `get_`, and they account for four of the nine tools shown on the plugin's Claude marketplace listing, which says users can access Zestimate home value estimates.